**Q: Our platform simply doesn't track a few of the figures the merchant agent expects. Returning 0 for those is fine, isn't it?**

A: It isn't. The `/scaffold-commerce-agent` command, part of the commerce-builder plugin in anthropics/commerce-agents, tells Claude to return each figure the platform lacks as `None` with a `note`, never zero.

Two neighboring rules cover other gaps. Alerts and issues that the platform has no object for are either derived from stock and orders or returned empty with a `note`. Gaps that affect the whole store go in a `limitations` list of `DataLimitation` in `get_merchant_context`. Each of these choices also lands in the decision record, the section the command writes into the project's `CLAUDE.md`.